After a merger, a state health agency has employees with addresses at two different domains. Tom, who administers Claude for Government, wonders whether the second group needs a separate deployment with its own admin screens, and whether a neighboring agency could register one of the same domains.

A single Claude for Government tenant can hold more than one domain, so Tom can verify both on the Identity and access page. Adding domains does not multiply the administration: the tenant keeps one set of admin portals regardless of how many domains are verified. Which organization a person joins is decided by the routing rules. The limit runs in the other direction, since a verified domain can belong to only one tenant. A domain verified in Tom's tenant cannot also be verified in the neighbor's.